Four places in the Model Context Protocol (MCP) draft specification must show that a feature is being retired: the deprecated registry, the "Deprecated" heading of the revision's `changelog.mdx`, the feature's prose, and its `schema.ts` entry, which gets a `@deprecated` JSDoc tag. Both tag and prose notice cite the proposal and the revision where deprecation takes effect. After acceptance, the author of the deprecation Specification Enhancement Proposal (SEP) makes these changes in its pull request, and the sponsor checks them before setting `final`.